Keeping a chat or connector app at the top of Claude's sidebar works differently for each kind of item. A chat uses "Pin" in the "···" menu that appears on hover. A connector app uses "Pin to sidebar," reached through the "+" shown when hovering over Library. Two limits apply: health and banking apps aren't pinnable yet, and certain Free accounts lack the "+". Pins collect under Pinned in the new look, the beta web and desktop layout gradually reaching Free, Pro, Max and Ultra.